**Postmortem puzzle. Our prompt handler for Inference hooks was healthy, only the file path was erroring, yet prompt checks stopped too. How?**

One circuit breaker covers prompt, tool call and file frames, and failures on any of them count toward it. In Inference hooks, a Claude Enterprise feature, sustained webhook failures attributable to your AI security server (timeouts, non-200 statuses, unparseable responses and so on) trip that breaker. Your file errors were enough to do it. After a trip, enforcement stops, Anthropic quits sending your server its traffic, and your organization's failure handling setting applies to every request, either blocking it or letting it proceed uninspected. The healthy prompt handler simply stopped being called.